`caller` is a field on the tool use blocks of the `computer` toolset in the Claude Messages API, and its type is `ToolUseCaller`. It records which party invoked the tool call. There are two possibilities: the model made the call directly, or a server tool made it on the model's behalf. The field appears on blocks such as `ComputerLeftClickToolUseBlock` and `ComputerMouseMoveToolUseBlock`.

```
caller: ToolUseCaller
```